# Troubleshooting: Claude's reply isn't fit to send as a text message

**Setting.** A dentist's booking app on Claude Platform sends Claude this prompt and texts the patient whatever comes back:

```
Write a reminder for this appointment.

Patient: Dana Okafor
Date: Thursday, March 12
Time: 2:30 PM
Treatment: Root canal, second visit
```

A reply recorded from Claude for this exact prompt had four faults.

**Stray asterisks and hyphens.** The reply opened with `**Appointment Reminder**` and held a hyphenated list. Those marks are Markdown syntax for bold text and lists, and a phone displays them as plain characters. The prompt never said that the reminder was a text.

**Bracketed blanks.** The reply contained `[phone number]` and `[Practice Name]`. Claude had been given neither fact, so it left gaps, and nobody fills them in before the message goes out.

**The treatment is visible.** "Root canal (second visit)" appeared in the message, where other people could read it on Dana's locked phone. Nothing in the prompt mentioned that others might see the text.

**Unwanted advice.** The reply told Dana to eat a light meal and arrive about 10 minutes early. Advice about the visit should come from the dentist, but the prompt didn't say what the reminder should cover.

**Fix.** All four faults trace to something the prompt omitted. The reply depends mostly on what the prompt puts in, so supply the missing facts before you rework any wording: the channel, the lack of review, the lock screen, the scope of the reminder, the practice name, and the phone number.

**If a fault survives the revision.** Some question is still open. Work out which one the prompt leaves unanswered, and add the answer to the prompt.